*We don't want test traffic on our production key. Should I open a separate organization for preserved-thinking replays?*

Stay inside the organization that produced the captures. A dedicated API key or workspace there is the ideal way to keep the test separate. Preserved thinking is the Claude API check, on models such as Claude Fable 5.2 and Claude Sonnet 5.5, that ties a `thinking` block to the conversation that produced it. A capture replayed with another organization's key is not diagnosed, so the run teaches you nothing about whether your application edits its history. Since every `/v1/messages` request sent by `drop_block_probe.py` is billed, a new organization would mean paying for a result you can't use.